When the same failure keeps appearing in an agent-driven code migration, the blame falls on a rule, and the rule gets amended; a one-off failure is simply handed to fixer agents to clear. This split is how the Claude Code Migration Kit (anthropics/code-migration-kit-with-claude-code) puts into practice the doctrine behind each of its steps, stated in its README as "you don't fix the code — you fix the process that produced the code."